The inventory-planner skill in Anthropic's Small Business plugin handles two edge cases around a season's end date. A few days of stock past that date may be carried when the owner asks for it, provided Claude states this rather than adding it silently. If the season ends before the stock could even arrive, Claude is told not to order at all, to say so plainly, and to put the item on the watch list for next season with a decide-by date already on it.